A developer who wants summarization of a long Claude API conversation and configures `clear_tool_uses_20250919` or `clear_thinking_20251015` has picked from the wrong feature. Those strategies delete tool results or thinking blocks as part of context editing (beta `context-management-2025-06-27`) and write no summary. Summarizing is handled by a separate feature with its own type and beta: compaction, which uses `compact_20260112` together with `compact-2026-01-12`.